**People say CI can run `ant apply` with no API key stored anywhere. What does that look like on GitHub?**

That's Workload Identity Federation, the recommended way to authenticate the `ant` CLI in CI. The GitHub Actions job requests an OIDC identity token and saves it to the file named by `ANTHROPIC_IDENTITY_TOKEN_FILE`. The identity must reach the organization and workspace recorded in the lockfile, `claude-lock.json`, or `ant apply` refuses it.

```yaml
permissions:
  id-token: write
env:
  ANTHROPIC_FEDERATION_RULE_ID: fdrl_...
  ANTHROPIC_ORGANIZATION_ID: 00000000-0000-0000-0000-000000000000
  ANTHROPIC_SERVICE_ACCOUNT_ID: svac_...
  ANTHROPIC_IDENTITY_TOKEN_FILE: /tmp/gha-jwt
```

With `id-token: write` granted, a step fetches the token for the audience `https://api.anthropic.com`:

```bash
curl -fsS -H "Authorization: Bearer $ACTIONS_ID_TOKEN_REQUEST_TOKEN" \
  "$ACTIONS_ID_TOKEN_REQUEST_URL&audience=https://api.anthropic.com" \
  | jq -r .value > "$ANTHROPIC_IDENTITY_TOKEN_FILE"
```